A platform engineer at a logistics company sets up the company's Claude Platform organization in code. A contractor working on route-planning dashboards asks for read access to the storage location where Terraform keeps its records, and the engineer wants to know what the contractor would see.

That record is Terraform state, which stores configured values in plain text. For organization resources managed through the Anthropic Terraform provider, currently in beta, state contains:

* How workspaces and service accounts are laid out.
* The federation issuers and federation rules.
* Identifiers of the organization's encryption keys.
* Endpoint URLs and header names for OpenTelemetry destinations.

If the configuration uses the `anthropic_organization_user` or `anthropic_organization_users` data source, member names, emails, and roles are in there too. No secrets are held for organization resources, but granting access would show the contractor everything listed here.